**Surely an AI that's right 90% of the time is already useful enough for patent work?**

Solve Intelligence, which builds patent AI on Claude, rejects that standard. Angel Wang, the company's Partnerships Lead, put it this way: "Patent work is not an area where 80% or even 90% is good enough. It has to be legally accurate, otherwise trust erodes." By 2023, language models could read long technical documents and draft claim language, according to Anthropic's case study on the company. The harder question was whether attorneys could rely on what a model produced, because the bar in patent law is unusually high and is partly a matter of professional judgment.